`schedule.cron.expression`, the 5-field POSIX cron string in the Anthropic Terraform provider's `anthropic_beta_deployment` data source, does not support extended cron syntax. That rules out fields for seconds or for the year, and it rules out the special characters `L`, `W`, `#` and `?`. Predefined shortcuts such as `@daily` are unsupported as well. A supported expression looks like `0 9 * * 1-5`, meaning weekdays at 9am.